After Claude does the wrong thing in a Claude Code session, the tempting move is to correct the result manually and carry on. A better response is to read the mistake as a bug report filed against the written guidance Claude works from, which is the CLAUDE.md file. Saying "add that to the CLAUDE.md file" is enough to have Claude compose the rule itself. Handled this way, every error becomes an improvement to the file.